A regulatory affairs associate at a small device startup needs to work out which approval route fits a new product, and she is wary of research built on whatever a search engine happens to return. The clinical-trial-protocol-skill, in Anthropic's anthropics/life-sciences GitHub repository, is a workflow that generates clinical trial protocols for medical devices or drugs, and it has FDA database access built in for FDA regulatory pathway research. In Step 1, the step that researches similar trials and FDA guidance, it draws on six FDA device and drug databases: 510(k), PMA, De Novo, Drugs@FDA, Orange Book and Purple Book. All of them are reached through direct FDA database URLs, and the skill uses no generic web searches for them. Her pathway research therefore comes from those named FDA databases.